Nadia's home-appliance brand is opening support for several new product lines at once. She needs many new waiting lines in Zoom Contact Center, staffed and scheduled by script, and the obsolete ones removed in bulk.

The classic OAuth scope, or named permission, for this is `contact_center_queue:write:admin` ("Manage your contact center queue information"). According to the Zoom plugin's classic scopes reference in anthropics/knowledge-work-plugins, it covers creating, updating and deleting queues, including Batch create queues with a template and Batch delete queues. It also covers assigning and unassigning queue agents, supervisors, teams, dispositions and disposition sets; updating a queue's operating hours and interrupt settings; assigning and removing inbox access queues; and scheduling a callback on a queue. Create business hours and Create a closure set are on its list as well. Updating or deleting those two is listed under `contact_center_operating_hours:write:admin`.